A junior rates analyst at an asset manager has been asked whether the Euro Bund future looks out of line with the cash bonds that can be delivered into it. Answering by hand means pricing the contract, finding the right bond and working through several calculations.

The `/analyze-bond-basis` command covers this job. It belongs to the partner-built LSEG Financial Analytics Plugin in Anthropic's GitHub repository anthropics/financial-services. The command analyzes the bond futures basis by pricing the future, identifying the cheapest-to-deliver (CTD) bond, computing gross and net basis along with the implied repo rate, and assessing basis trade opportunities. The analyst runs it with the future's RIC, which is the contract's identifier:

```
/analyze-bond-basis FGBLc1
```

FGBLc1 is the RIC that the command gives as its example for the Euro Bund.